**Are the browser toolsets limited to the Claude API?**

*We run Claude through Amazon Bedrock. I assumed the SDK browser toolset needs the direct Claude API. Is it off the table for us?*

It isn't. The browser and computer toolsets in the Anthropic Python and TypeScript SDKs are in beta on all of these platforms:

- Claude API
- Amazon Bedrock
- Claude Platform on AWS
- Claude Models on Google Cloud (Anthropic managed)
- Claude Models on Google Cloud (Google managed)
- Microsoft Foundry

What changes is the client object. The default `Anthropic` client, created with `Anthropic()` in Python or `new Anthropic()` in TypeScript, calls the Claude API. For any other platform in the list, create that platform's SDK client in its place. In your case that is the SDK client for Amazon Bedrock.